**Q: I was sure the Claude Agent SDK waits for my MCP servers before the first query. Now one of them shows up as "pending" when the session starts. Is it broken?**

A "pending" status is expected for a slow server. Version 0.3.142 of the Claude Agent SDK for TypeScript made MCP (Model Context Protocol) servers connect in the background by default, which was a breaking change. Sessions start immediately, and a slow server reports `status: "pending"` in `init` until it is ready.

Two settings change this. Setting `MCP_CONNECTION_NONBLOCKING=0` restores the old behavior, in which the session waits up to 5 seconds before the first query. Marking an individual server `alwaysLoad: true` requires that server in turn 1.